`session.status_idled` and `session.status_run_started` are webhook event names in Claude Managed Agents (beta). On a session's event stream, the matching events go by different names: `session.status_idle` corresponds to the `session.status_idled` webhook, and `session.status_running` corresponds to the `session.status_run_started` webhook. These two pairs are examples of session webhook events whose names differ from their stream counterparts.